**Claude Code assumes the wrong window size**

When Claude Code treats a model's context window as a different size than it really is, look at the model ID you are using. An LLM gateway alias is one example of an ID for which Claude Code can get the size wrong. The context window holds everything Claude knows about the session, and you can fix Claude Code's figure for it. That fix is called correcting the window for a gateway or custom model ID.